**`CLAUDE_CODE_DISABLE_FEEDBACK_SURVEY`**

`CLAUDE_CODE_DISABLE_FEEDBACK_SURVEY` governs the session quality surveys in Claude Code, the ones that ask "How is Claude doing?" Setting this environment variable to `1` disables them outright. When you would rather set a sample rate for the surveys than remove them completely, use the `feedbackSurveyRate` setting in place of the variable.

```bash
export CLAUDE_CODE_DISABLE_FEEDBACK_SURVEY="1"
claude
```